**Review notes on a cost estimator for Claude Managed Agents**

The Python function under review estimates what a session costs at Anthropic's rates:

```python
def estimate(token_cost, wall_clock_hours, overnight):
    if overnight:
        token_cost *= BATCH_DISCOUNT
    return token_cost + wall_clock_hours * 0.08
```

**Remove the batch branch.** The Batch API discount is a Messages API modifier that doesn't carry over to Claude Managed Agents. Sessions are stateful and interactive, and no batch mode exists for them, whatever time of day they run.

**Replace `wall_clock_hours` with time in `running` status.** The rate of $0.08 USD per session-hour is right, but only `running` time is metered, to the millisecond. Periods in `idle`, `rescheduling` or `terminated` status add no runtime, so wall-clock time can overstate the charge.

**Account for the inference location.** If the agent's `model.inference_geo` is pinned to `"us"`, the data residency multiplier raises the token rates to 1.1x the standard ones for sessions that run this agent. The Messages API uses the same multiplier for US-only inference. It belongs on the token term of the estimate.

**Account for speed.** An agent whose `model.speed` is `"fast"` pays fast mode premium pricing, so the caller has to compute `token_cost` from those prices.

**Add web search.** Searches triggered inside a session cost $10 USD per 1,000.

A revised version:

```python
def estimate(token_cost, running_hours, searches, us_only):
    if us_only:
        token_cost *= 1.1
    return token_cost + running_hours * 0.08 + searches * 10 / 1000
```